**Where does Claude fit into what GitLab sells? I only have a vague idea of what the company does.**

GitLab makes a DevSecOps platform, meaning one that covers software development, deployment and security, and the platform helps companies manage the entire software development lifecycle. Anthropic's customer story on GitLab calls it "the most comprehensive DevSecOps platform." GitLab uses Claude, Anthropic's family of AI models, to drive AI-powered features across that platform. According to the story, Claude lets GitLab deliver these AI features while maintaining the stability and security that its customers demand.